**SEP-2567 on the server author's problem**

SEP-2567, the Model Context Protocol (MCP) proposal created 2026-03-11, argues that server authors could not design correctly around sessions. Authors decide what state to scope to a session, so they need to know what a session corresponds to. Its example is a Playwright server that ties a browser instance to the session: that span might be one user turn, one agent process, or one long-lived chat. The spec did not specify which, and hosts gave different answers, so the server did not control the semantics it depended on.